**Successful versus failed tool result in the Claude API: which fields change?**

One field is added, `is_error`, and the shape is otherwise the same. Both kinds are `tool_result` blocks, both carry the `tool_use_id` that matches the `id` of Claude's `tool_use` block, and both have `content`. For a failure, `content` holds the error text. Side by side in Python, where `block` is the `tool_use` block:

```python
# Success
{"type": "tool_result", "tool_use_id": block.id, "content": json.dumps(result)}

# Failure
{
    "type": "tool_result",
    "tool_use_id": block.id,
    "content": str(exc),
    "is_error": True,
}
```

The `type` value stays `"tool_result"` and the ID still has to match the call, so the only structural signal of failure is `"is_error": True`.